"I am faster without it," says Ingrid, who has written billing endpoints for years. Her teammate Sam would like her to give Claude Code a second look, but he suspects she has a point.

She likely does, for code she writes routinely, and Anthropic's Claude Code champion kit advises saying so. The better suggestion is to try Claude Code on the work she tends to avoid, where its leverage is highest: legacy files, unfamiliar services or test scaffolding. Sam asks Ingrid which chore she has been dodging, and she names an old reporting module without tests. The evidence that the kit recommends is a simple comparison. They time one tedious task both ways, once by hand and once with Claude Code, and look at the results together.